**Do I still send `external_id` when creating a user profile?**

*My older integration puts `external_id` at the top level of the Create User Profile body. Is that still how I describe the customer?*

That shape belongs to the legacy beta headers. On the Claude API's beta `POST /v1/user_profiles` endpoint, details about the entity go in the optional `external_user_details` object, as your platform states them. Its fields are `account_status`, `country`, `email_hash`, `entity_type`, `name_hash`, `onboarded_at` and `reference_id`, and every one of them is optional.

The object is not accepted under the legacy `user-profiles-2026-03-24` and `user-profiles-2026-08-18` beta headers. Those two take the top-level `external_id` instead, and `user-profiles-2026-08-18` also takes `external_user_onboarded_at`. Check which beta header your integration sends before you change the body.